A compliance lead at a medical laboratory has already had private messages to Claude switched off in Slack. Now she is hunting for one master switch that stops Claude from touching employees' own linked accounts in team channels, and she can't find it.

No such switch exists. In Slack channels, Claude Tag, the Claude app that works there, can use a member's own claude.ai connectors for that member's requests after the member allows it. No organization setting turns off personal connectors in channels entirely.

Individual connectors can be restricted for the organization on the **Connectors** admin page. Whatever remains unrestricted has to go on her list of tools that must stay free of protected health information (PHI), alongside the tools the laboratory connected itself, because Claude Tag is not covered by Anthropic's Business Associate Agreement.